# Integration intake form, filled in: eDiscovery connector

An organization owner in a Claude Enterprise organization completed this form before connecting an eDiscovery tool to the Claude Compliance API.

**What does the tool do?**
It reads chats and files. It has no deletion feature.

**Credential type**
A Compliance Access Key, whose secret begins with `sk-ant-api01-`.

**Scopes to select**
`read:compliance_user_data` alone. Because the tool never removes anything, `delete:compliance_user_data` stays unselected.

**What else can the credential read?**
More than the tool asks for. The scope spans chats, messages, files, projects, session metadata and transcripts, organization users, user preferences, and group members. In each organization that the key covers, it opens every chat, file, project, and session transcript, even content that the primary owner has not seen.

**What if deletion is added later?**
Removing user chats, files, projects, or code artifacts requires `delete:compliance_user_data`, and such deletions are permanent. The workflow would then hold two keys, one for reading and one for deleting, so that a leak of the read key could not destroy data.

**How is the credential issued?**
1. Open `claude.ai/admin-settings/api-access` and find the **Keys** section.
2. Click **Create key** and enter a name.
3. Select the scope, then click **Create**.
4. Copy the secret at once, since claude.ai shows it in full only this one time.

**Where will it be stored?**
In the secrets manager. It must not be placed in source control or in SIEM forwarder configuration, and it gets the same handling as a production database credential.